**The `seats` field at `1` or `0` in Claude Approvals**

`seats` is the field in a Claude Approvals policy rule that sets how many people a change needs. With `seats: 1`, the author can meet the requirement alone. With `seats: 0`, a GitHub pull request can merge without any human review, whether a person or a bot wrote it. To require approval from a person other than the authors, add a policy rule that excludes authors. Approvals is in public beta on Team and Enterprise plans.